`go env -w GONOSUMDB=go.example.com` is all an agent needs when `proxy.golang.org` has already cached the wanted version of a module from a host outside Anthropic's well-known list. In a `limited` Claude Managed Agents (beta) sandbox, the checksum lookup is then the only failing step. No `allowed_hosts` entry and no `GOPRIVATE` setting are required. The module goes unverified against `sum.golang.org`, so the host must be trusted. When both settings are in use, `GONOSUMDB` has to repeat every `GOPRIVATE` host:

```bash
go env -w GOPRIVATE=go.example.org
go env -w GONOSUMDB=go.example.com,go.example.org
```